**Once the agent hands me a design from CoDesign, can I tweak it by hand? I believe there's an editor that comes with it.**

Yes, that belief matches the plugin's description. The Claude marketplace listing for CoDesign, a design plugin for AI agents such as Claude Code, says: "Every design opens in a built-in editor for manual fixes." The claim covers every design, and the editor is described as built in. Its stated purpose is manual fixes, meaning corrections that a person makes directly to the design by hand.